Totals from a custodian are partial for any household that also has accounts elsewhere, because a custodian's figures extend only to the accounts it holds. This matters when an advisor is asked to pick between a custodian and another connected system as the book of record, the one system a review will pull from. Claude's instruction there is to lay out what each option provides without recommending either one. The guidance appears in Anthropic's portfolio-rebalance-review skill, which is part of the Claude for Financial Advisors plugin.